**Which slash command starts Learning Output Style?**

None is needed. Once you have installed the Learning Output Style plugin for Claude Code, it activates automatically at the start of a session. It requires no slash commands and no special invocations. You carry on with your coding tasks the way you normally would, and Claude pauses at strategic points to ask for your input. The only step on your side is the installation, and after that the learning mode is on when a session begins.